**Q: My request to the Claude API beta came back with a 409 and `gcp_project_controlled_by_another_organization`. I own this Google Cloud project, so what is it complaining about?**

That error code means another organization has data controls turned on for the same Google Cloud (GCP) project, or turned them off recently. The Claude API returns it with HTTP status 409, and the error message says how long to wait, so read the message before you retry. The details object is `BetaGCPProjectControlledByAnotherOrganizationErrorDetails`, and its only field is `error_code: "gcp_project_controlled_by_another_organization"`. Proof of ownership has a separate code, `gcp_project_not_verified` (HTTP status 400), which is returned when your organization has not proved that it owns the project holding the key or bucket.